**Diagnosis says `reserialized`. I never edit history, I just load it from my own message classes. What's going on?**

Your message classes are doing the editing. Preserved thinking on the Claude API verifies a replayed `thinking` block against the conversation that preceded it, and a lossy trip through an app's own model alters that conversation in small ways: interior whitespace shifts, numbers are formatted differently, keys get coerced, text gets trimmed. The result is pattern `reserialized`, kind `blocks_modified`, typically with many blocks of different types each differing slightly.

Check for `from_dict`/`to_dict` conversions, JSON re-encoding of the history, and `.strip()` on content. The fix is to save the wire JSON, meaning the messages as they were sent and received, and replay that. Never reconstruct messages from domain objects.